**Require SSO after an identity provider switch**

Require SSO, which appears as "Require SSO for Claude" and "Require SSO for Console", makes single sign-on mandatory and is turned off before the old connection is deleted during an identity provider switch. It stays off afterward until an administrator turns it back on. A Claude or Claude Console organization that required SSO before the switch should test the new connection first and then re-enable the setting.